**Q: Our whole app is written against OpenAI's SDK. My manager wants to try Claude this week. Are we looking at a rewrite just to test it?**

No rewrite is needed for a test. The Claude API has an OpenAI-compatible endpoint, launched on February 27, 2025, that lets you try Claude models from an existing OpenAI integration. You change only three things:

1. The API key.
2. The base URL.
3. The model name.

Keep the scope in mind when planning the trial. This compatibility layer supports core chat completions functionality, so it suits the parts of your app that make chat completion calls. The Claude Platform docs cover it under the name OpenAI SDK compatibility.